Which terminal programs do our engineers run Claude Code in? A developer-experience lead at a mapping software company wants that chart before standardizing laptop setups, and a colleague has searched exported session data for it in vain.

Neither the local nor the remote session endpoints of the Compliance API (Claude Enterprise only) return host and device metadata such as terminal type and workspace paths. OpenTelemetry logging, available for Cowork and Claude Code, does include it.

The two options differ in who does the work. OpenTelemetry data is pushed to the company's OTLP collector, the service that receives the stream. An admin configures an OTLP endpoint and content-capture settings, and the company runs the collector and storage. Compliance API sessions are Anthropic-hosted and pulled over HTTPS with the existing Compliance Access Key. The terminal chart requires the OpenTelemetry setup.